At an engineering firm that runs its CAD-review agent on in-house servers, one session hasn't moved for an hour. It shows `idle` with `stop_reason: requires_action`, and the event history holds no error. The developer assumes a stop command would be pointless, since nothing is running.

Ordinarily that's correct: in Claude Managed Agents, a `user.interrupt` sent to an already-`idle` session is normally a no-op. Self-hosted environments have an exception. When a worker claims a work item and fails it, for instance through a memory-store mount error, the session sits in exactly this state with no error event. Here `user.interrupt` re-queues the work for the next worker claim. In the TypeScript SDK:

```ts
await client.beta.sessions.events.send(sessionId, {
  events: [{ type: 'user.interrupt' }],
});
```

This re-queuing applies to sessions on a self-hosted environment whose worker failed the claimed item.